**Q: During the pre-check for workload authorization grants, I listed agents and the log line shows status `200`, but it also has a `workspace` field. Good enough to continue?**

Stop there. On self-hosted Claude Managed Agents, a `workspace` field on that line means the standard setup steps for grants (beta) can open other hosts. Follow the rules for `config.mcp.allowed_hostnames` in the documentation in your release's archive instead.

The check passes only when you list agents through the API and a server's `info`-level log has that call's `/v1/agents` `request` line with status `200` and no `workspace` field. A missing line or a different status is a separate problem: fix the call or the log level, then try again. Do this check before you allow any hosts.